# Prefill

Prefill is the technique in the Claude Messages API of making the final item in `messages` an `assistant` message. The response then continues immediately from that message's content, which constrains part of what the model writes. Support depends on the model: where prefill is not supported, creating a message that ends with a partial `assistant` response returns a 400 error. This example is for models that support prefill:

```json
[
  {"role": "user", "content": "What's the Greek name for Sun? (A) Sol (B) Helios (C) Sun"},
  {"role": "assistant", "content": "The best answer is ("}
]
```